Suppose you just created a Claude Platform organization, and refreshing your linked AWS account, Google Cloud project, or Azure subscription in the Verification Portal doesn't pick it up. Waiting a few minutes and clicking **Refresh** again is the step to take, and it applies when the organization is a recent creation. The portal message that matches this situation reads “No Claude Platform organization was found for this account”.